An inference hook file check in Claude Enterprise lets an organization's data security tools allow or deny a file that someone attaches in a chat or project. If the file is denied, it isn't stored and it isn't passed to Claude. The organization sets the allow or deny rules in its own tools. File checks were in beta as of December 9, 2026.